**I hit submit on our Enterprise Frontier Safeguards application and got a message that our organization isn't eligible yet. How long until someone reviews it?**

Nobody will review it. When that message appears at submission, the Verification Portal didn't send the application, so no decision follows. A successful submission for Enterprise Frontier Safeguards (EFS, in beta) shows **In review** on the application's page.

There's also an opposite case to recognize. If the portal displays a button such as **Set up organizations** or **Accept terms** where the application would be, your company is already eligible and has no need to apply. Go straight to Finish setup, the step where eligible companies complete their EFS setup.